A quoting specialist fears that an automated draft will list the wrong parts or stale prices. At World Wide Technology (WWT), the Claude quoting automations include built-in validation for exactly this, according to Anthropic's case study. The validation confirms that the bill of materials, meaning the list of hardware and software in the configuration, matches what the customer asked for and carries the correct pricing from WWT's vendors. Greg Schloemann, VP in WWT's AI Transformation Office, explained what the change means for advisors: "With our initial launch, we're automating routine quotes, which frees our advisors to focus on the complex, high-value work that needs a human touch, and to spend more time supporting our sellers and customers."